A Model Context Protocol (MCP) client may want a server's metadata first and a connection only afterward. That lookup happens over HTTP, and the official extension that defines it is called Server Cards. Developers can find it in the `ext-server-card` repository of the `modelcontextprotocol` GitHub organization. Because Server Cards is still in Beta, its behavior is not yet fixed and breaking changes remain possible. Whether it will end up as a Stable extension or be promoted to Core, meaning the core MCP specification, is not yet stated.